A search pattern that ends in an equals sign finds keyword arguments and misses dictionary entries. That gap matters when moving from 0.x to 1.x of the `anthropic` Python SDK, because the removed sampling settings show up in both forms:

```
top_p=     keyword argument
"top_p"    quoted dict key
```

The same holds for the other two removed parameters, `temperature` and `top_k`. A wider search also brings in false matches, such as a thermostat's `temperature` variable. Those do not feed Anthropic SDK calls and are kept as they are.